Every month Olu, a developer at a Claude Enterprise customer, exports per-person Claude cost. He ends each range at 23:59:59 on the last day so that the next month doesn't leak in, and he once tried to fetch sixty days in a single call.

The legacy `GET /v1/organizations/analytics/user_cost_report` endpoint (API key scope `read:analytics`) makes the first habit unnecessary. Its `ending_at` parameter is exclusive, so midnight on the first of the next month is the natural end. A `starting_at` or `ending_at` in the last second of a minute, such as 23:59:59, counts as the start of the next minute anyway.

```
GET /v1/organizations/analytics/user_cost_report?starting_at=2026-05-01T00:00:00Z&ending_at=2026-06-01T00:00:00Z
```

Sixty days is too long, because a range may span at most 31 days. If Olu omits `ending_at`, it defaults to now or to `starting_at` plus 31 days, whichever is earlier.